**`context.route("**/*", ...)` paired with `isAllowed` (TypeScript)**

`context.route` installs a request hook on a Playwright browser context. A TypeScript driver for Claude's browser toolset (beta) can point it at the `isAllowed` function that its URL policy already uses, leaving one copy of the rules. This `isAllowed` is an example, not a production policy:

```typescript
const ALLOWED_HOSTS = ["example.com", "iana.org"];
const SCHEME_PREFIX = /^[a-z][a-z0-9+.-]*:/i;

function isAllowed(url: string): boolean {
  if (url.toLowerCase() === "about:blank") {
    return true;
  }
  const withScheme = SCHEME_PREFIX.test(url) ? url : `https://${url}`;
  const parsed = URL.parse(withScheme.replaceAll("\\", "/"));
  const host = parsed?.hostname ?? "";
  const listed = ALLOWED_HOSTS.some((name) => host === name || host.endsWith(`.${name}`));
  return (parsed?.protocol === "http:" || parsed?.protocol === "https:") && listed;
}

// In the driver class
await context.route("**/*", (route) =>
  isAllowed(route.request().url()) ? route.continue() : route.abort("blockedbyclient")
);
```

Service-worker requests, WebSocket handshakes and redirect hops go around it.